**Are calls that edit the same file serialized with Managed Agents async tools?**

*Two scripts in my Claude Managed Agents session (beta, async tools) both write to one file. Will the API queue those calls for me? And if not, can I count on them running in parallel?*

Count on neither. Scripts are how the agent makes tool calls when async tools are on, and those calls can execute simultaneously even if they modify the same files. Touching a common file doesn't earn them a safe ordering.

Parallelism isn't promised either: the API gives no guarantee that any given pair of calls will overlap in time. A job in which one call depends on another being active at that same moment has nothing to rely on.